**Q: Say the legal research tool comes back nearly empty on whether AGPL's network trigger is enforceable in some jurisdiction. What is Claude supposed to do during an `/oss-review` run?**

A: Report what was found and stop. The "No silent supplement" rule in the `/oss-review` skill of Anthropic's claude-for-legal ip-legal plugin applies when the configured legal research tool returns few or no results for a rule the memo needs. It tells Claude not to fill the gap from web search or model knowledge without asking. Claude instead offers four options: broaden the search query, try a different research tool, search the web with results tagged `[web search — verify]` to be checked against a primary source, or flag the point as unverified and stop. A lawyer decides whether to accept lower-confidence sources.